The ticket on the board of a ski-resort snow-report generator reads: "change how the Claude calls behave on the wire, but stay on OkHttp." A developer picks it up and starts forking the whole Anthropic Java SDK.

A fork is more than the job needs. The first move is to try the SDK's available network options, before replacing the default HTTP client at all. If those options don't cover the change, the SDK supports a customized `OkHttpClient` in three steps:

1. In the build file, swap the `anthropic-java` dependency for `anthropic-java-core`, the artifact with the core logic.
2. Copy the `OkHttpClient` class out of `anthropic-java-client-okhttp` into the project's own code, and modify that copy.
3. Construct `AnthropicClientImpl`, or `AnthropicClientAsyncImpl` for asynchronous calls, using the customized client.

This works because the implementation classes in `anthropic-java-core` can work with any HTTP client.